**HubSpot works in new Claude Tag threads, but what about my old one?**

*Our admin connected HubSpot this morning. I've got a long thread with Claude from before that, and I'd hate to lose it by starting over. Can it use HubSpot there?*

You can keep the thread. New threads pick up the Claude Tag HubSpot connector on their own, while in an existing thread you need to ask Claude to use the service by name. So say "HubSpot" in your message, for example by asking Claude to use HubSpot to check a deal. The thread should be in a channel where the connector is on, because those are the channels where Claude can read HubSpot data.